While writing a Python report for a résumé-coaching platform, a developer searches a customer's record for a field about retention approval and finds nothing by that name. The platform gave this customer zero data retention (ZDR), not Enterprise Frontier Safeguards (EFS).

The field to read is `programs.efs.status`. On Claude Platform, ZDR for a platform's end customers relies on the same mark as EFS, meaning the eligibility mark placed on the customer's user profile. Since one mark covers both, a ZDR customer's status appears under the EFS name. The C# and Go SDKs spell it `Programs.Efs.Status`.

The sharing stops at the mark. ZDR comes with its own terms and its own workspace, so the platform sets those up separately and sends the customer's ZDR traffic through the ZDR workspace.